A site reliability engineer lets Claude Code work in auto mode and has two questions. Can every shell command be checked, not only the risky-looking ones? And when a command is refused, where does he find out why?

Claude Code 2.1.193 addressed both. It added the `autoMode.classifyAllShell` setting, which routes all Bash and PowerShell commands through the auto-mode classifier. Without the setting, only commands that match arbitrary-code-execution patterns go through the classifier.

The same release added auto-mode denial reasons in three places: the transcript, the denial toast, and the recent denials list in `/permissions`. If he misses the toast while looking at another window, he can open `/permissions` or read back through the transcript to see the reason for the denial.